# Worked example: planning a warehouse assistant with thinking on the Claude API

A team wants an assistant that answers questions such as "Can we fill these three orders this week?" It must look up quantities with tools, and staff want to watch its progress. Thinking, the work Claude does before answering, is a stable feature on the Claude API, and `claude-sonnet-5-6` is among its supported models.

**Step 1: Is thinking worth using?** It helps most when an answer depends on steps, as in math, coding, analysis and agent work. Weighing several orders against stock qualifies. A plain lookup gains little. Thinking also adds no facts that Claude lacks, so the quantities still have to come from the tools.

**Step 2: The agent logic.** With thinking, an agent can reason after one tool call and before the next, and it can retain that reasoning when the following turn begins. The team starts from "Build an agent that thinks across tool calls", an Anthropic example that shows both behaviors in a small inventory agent. The application has one firm duty here: it sends thinking blocks, the parts of a response that hold thinking, back to the API during a tool loop. In other turns this is recommended.

**Step 3: The screen.** Staff can read a summary of the thinking while it streams in, with the answer displayed afterward. Anthropic's "Streaming thinking summaries" example demonstrates that order. The team labels the area "Summary of reasoning", because a different model writes the text from Claude's full thinking.

**Step 4: The trade-off.** Setting `display` to `"omitted"` would remove the thinking text ahead of a streamed answer and let the answer start sooner. The cost would not change, since full thinking is billed with every `display` value. Staff asked for visibility, so the team keeps the summary.